A student with a set of lecture notes can tell Claude, "These are my notes so far. Map how the ideas connect so I can see what's still missing." Lab data or a hard problem works as well and can lead to a chart, a quiz or a correction. The result is an inline visual, drawn within Claude's answer from uploaded files, the conversation so far, or what Claude knows about that person. Any plan can use it during the beta, on the web at claude.ai or in the Claude desktop apps, but not on mobile yet.